Before a product launch, Mei, a site reliability engineer, needs the full picture of how much traffic her workspace may send. Her current method is to fetch the workspace's custom values, fetch the company-wide values separately, and merge the two by hand.

One call to the Claude API's List Workspace Rate Limits endpoint replaces that merge when it carries `include_inherited=true`:

```bash
curl "https://api.anthropic.com/v1/organizations/workspaces/$WORKSPACE_ID/rate_limits?include_inherited=true" \
    -H 'anthropic-version: 2026-10-21' \
    -H "Authorization: Bearer $ANTHROPIC_API_KEY"
```

With that parameter, the response contains every group with organization-level limits that the workspace can see, including groups that have no workspace-level override. For each group it lists the values inherited from the organization along with the workspace's own overrides, and each value's `source` says which kind it is. Without the parameter, Mei would see only the overrides, since `include_inherited` defaults to `false`.